The engineering director of a podcast hosting service wants two lists: Claude Code activity tied to named people, and activity tied to API keys. The Claude Code Analytics API, an Admin API endpoint, already draws that line. Every record has an `actor` object identifying the user or API key behind the Claude Code actions, and its `type` takes one of two values. A `user_actor` comes with `email_address` and appears for people who authenticate through OAuth, the most common case. An `api_actor` comes with `api_key_name` and appears for users who authenticate with an API key.

```python
actor = record["actor"]
if actor["type"] == "user_actor":
    people.append(actor["email_address"])
elif actor["type"] == "api_actor":
    keys.append(actor["api_key_name"])
```

In this Python snippet, `record` is one item from the response's `data` array, and checking `type` first tells the code which identifying field to read.